A student building her first document question tool with the Claude API knows she must cut her lecture notes into pieces before any of them go into a prompt. She wants a map of the options before writing code.

The step she faces is text chunking in a RAG (Retrieval Augmented Generation) pipeline, and it has three main approaches. Size-based chunking divides text into strings of equal length. Structure-based chunking follows the document's natural structure, meaning its headers, paragraphs and sections. Semantic-based chunking uses natural language processing to group related consecutive sentences. Besides these three, sentence-based chunking is a practical middle ground: it splits text into sentences with regular expressions and groups them into chunks, with optional overlap. She can compare the four against her notes, asking whether they have dependable headers and how much implementation complexity she will accept.